**Can we get "config as code only" for Claude Tag?** *Our team wants every Claude setting reviewed in Terraform rather than clicked into a UI. How close can we get?*

Close, though not all the way. Have an organization owner enable Claude Tag read-only mode, an organization setting that makes claude.ai and Slack turn down most manual changes. Your pipeline, meaning the scripts or Terraform configuration that call the Claude Tag API, then becomes the main source of Claude's settings.

"Main" is not "only," because the mode has exceptions. People can, for example, still edit the contents of a Claude Tag Bundle, which is what gives Claude access to things such as repositories. The Claude Tag API is a beta for Claude Enterprise organizations only.